**Do I still have to resume paused turns myself?**

*I've used the Python tool runner for a good while, and my understanding is that it won't continue after a `pause_turn` stop unless I handle it. Still true?*

That depends on your SDK version. From `anthropic` 1.1.0, the Python package's beta tool runner, `client.beta.messages.tool_runner(...)`, resumes `pause_turn` by itself. Your understanding matches earlier releases, which do not resume it.

The `pause_turn` value is the `stop_reason` that the Claude API returns when a server-side tool hits its iteration limit and the turn needs to be continued. Check which `anthropic` version you have installed: on 1.1.0 or later the runner does the resuming, and on anything older the runner leaves that job to your code.